**Q: I keep hitting "No file checkpoint found for this message" when rolling back my agent's edits. Is there a sequence that avoids it?**

Yes. In the Claude Agent SDK, that error means the UUID you supplied has no checkpoint data, and the fix has four steps:

1. Set `enableFileCheckpointing: true` (TypeScript) or `enable_file_checkpointing=True` (Python) on the original session.
2. Capture the first user message UUID as your restore point.
3. Let the session complete fully.
4. Resume with an empty prompt and call `rewindFiles()` once.

Here is step 4 in TypeScript, where `opts` holds the original options with checkpointing enabled, and `sessionId` and `checkpointId` come from the first run:

```typescript
const rewindQuery = query({
  prompt: "",
  options: { ...opts, resume: sessionId }
});

for await (const msg of rewindQuery) {
  await rewindQuery.rewindFiles(checkpointId);
  break;
}
```